How long the Anthropic Ruby SDK waits before retrying a Claude API request comes from the response's `retry-after` header, with a short exponential backoff as the alternative. Whether it retries at all is not always settled by the HTTP status: a `true` or `false` value in one header takes precedence over the status, and that header is `x-should-retry`.